**Typed Swift values in as few as three lines**

As few as three lines of code can be enough to get a typed Swift value back from a model, by Anthropic's account in a post dated June 8, 2026. The mechanism is guided generation, which returns results as typed Swift values. It belongs to the framework Apple provides so that developers can tap into models natively from Swift: the Foundation Models framework, for which Anthropic was announcing Claude support in that post.